**Where do the model, token limit and prompt go in a streamed C# call?**

*Hey folks, I'm tinkering with Claude from C# and want a haiku streamed back. I can't work out where to set the model name and output limit. Is there a settings object?*

Yes, it's `MessageCreateParams`. With the Claude API C# SDK you fill in `Model`, `MaxTokens` and `Messages`, then hand the object to `client.Messages.CreateStreaming`, where `client` is your SDK client. This request streams from `claude-opus-5-6`:

```csharp
using Anthropic;
using Anthropic.Helpers;
using Anthropic.Models.Messages;

var parameters = new MessageCreateParams
{
    Model = "claude-opus-5-6",
    MaxTokens = 64000,
    Messages = [new UserMessageParam { Content = "Write a haiku" }]
};

var message = await client.Messages.CreateStreaming(parameters).Aggregate();
```

The prompt is the `Content` of a `UserMessageParam`. `.Aggregate()` returns only the finished `Message`. To handle events as they arrive, collect them with a `MessageContentAggregator` instead, and read the stream once, because each pass sends a new request.